A developer who wants to build an interactive Zoom chatbot from nothing, in Node.js, can follow a step-by-step example that ships with a Claude plugin. That plugin is the partner-built Zoom plugin in the GitHub repository anthropics/knowledge-work-plugins, whose purpose is planning, building and debugging Zoom integrations. Its team-chat skill holds the example under the title "Chatbot Setup - Complete Working Example." The claim that the code is complete and production-ready is the guide's own.